Compared with `server-side-fallback-2026-07-01`, the Claude API beta `server-side-fallback-2026-06-01` differs in four ways. It rejects `"default"` with a 400 error and takes lists. Unsupported `thinking`, effort or task budget is a 400 error, so set the whole field on the entry. An entry's `output_config` replaces the whole object, with no field-by-field combining. `null` on an entry counts as not set. The two agree elsewhere: an unsupported `speed: "fast"` from the request runs at standard speed, and refusals have the token fields, as both are fallback credit betas. Other `server-side-fallback` betas make `fallbacks` return 400.